**Skill stacking in Claude Code**

Skill stacking means putting several skill invocations at the start of one message typed at the Claude Code prompt in a terminal. A skill is a `SKILL.md` file of instructions invoked as `/skill-name`.

```text
/write-tests /fix-issue 123
```

This message loads both `write-tests` and `fix-issue`, and each one receives the trailing text `123` through its `$ARGUMENTS` placeholder. Stacking works only at the terminal prompt. When the same line arrives through the Agent SDK or `claude -p`, Claude Code loads just the first skill and hands it the rest of the line as arguments.